`client.beta.webhooks.unwrap()` in the Anthropic Python SDK verifies a Claude Managed Agents webhook delivery and parses it into an event. It takes the decoded raw body and the request headers, and it uses the signing key that the client reads from the `ANTHROPIC_WEBHOOK_SIGNING_KEY` environment variable. A handler that wakes a self-hosted sandbox worker then inspects `event.data.type` and ignores every type except `"session.status_run_started"`.

```python
event = client.beta.webhooks.unwrap(raw.decode(), headers=headers)
if event.data.type != "session.status_run_started":
    return {"status": "ignored"}
```